**Q: I figured the MCP Kotlin SDK was the only dependency the weather example needed. Is there more to add?**

Yes, four more. Alongside the Model Context Protocol (MCP) Kotlin SDK, the Kotlin weather server tutorial depends on three Ktor artifacts at version 3.2.3 and on `slf4j-simple` at version 2.0.17. In `build.gradle.kts`:

```kotlin
val mcpVersion = "0.16.0"
val ktorVersion = "3.2.3"
val slf4jVersion = "2.0.17"

dependencies {
    implementation("io.modelcontextprotocol:kotlin-sdk:$mcpVersion")
    implementation("io.ktor:ktor-client-content-negotiation:$ktorVersion")
    implementation("io.ktor:ktor-serialization-kotlinx-json:$ktorVersion")
    implementation("io.ktor:ktor-client-cio:$ktorVersion")
    implementation("org.slf4j:slf4j-simple:$slf4jVersion")
}
```

The server calls the National Weather Service API through a Ktor `HttpClient(CIO)` that installs `ContentNegotiation` with JSON handling, which is where the Ktor libraries come in.